**Could somebody map out the 5.6 models for me? I want to know which AWS or Azure-hosted service lets them resume a response that was cut short.**

For the Resumable Messages beta, where Claude continues a paused turn from a resumption token, the listings are:

| Platform | Claude Opus 5.6 | Claude Sonnet 5.6 |
| --- | --- | --- |
| Amazon Bedrock | Not listed | Not listed |
| Amazon Bedrock (bedrock-runtime) | Not listed | Not listed |
| Claude Platform on AWS | Listed | Listed |
| Microsoft Foundry (hosted on Azure) | Not listed | Listed |

Among these four, Claude Platform on AWS is the only one with both models. Azure-hosted Foundry works for Claude Sonnet 5.6 alone, and both Bedrock offerings stop at Claude Opus 5.5 and Claude Sonnet 5.5.